A single Usage and Cost Analytics API report, grouped by project and project tag, lists each claude.ai project's spend for last month beside its cost code. This suits a Claude Enterprise organization in which every department covers the cost of its own projects. The project tag supplies the code: it is a label on the project made of a tag key, such as `cost_code`, and a value, such as `CC-4410`. Only Claude Enterprise organizations can get this report, which is in beta.